**Inherited a Docker Compose MCP tunnel for Claude Enterprise, and setup just generated a new CA. Which files do I check, and what if the check fails?**

Both files are under `data/` in the deployment directory: the certificate authority (CA) is `data/ca.crt`, and the server certificate is `data/tls.crt`. On the first host, run this from that directory with OpenSSL 3:

```bash
sudo openssl verify -no-CApath -no-CAstore -CAfile data/ca.crt data/tls.crt
```

An `OK` confirms that the stored CA signed the stored server certificate, and you can continue switching to the CA that setup added. Any other result ends the switch there, and you revoke nothing. This procedure is for an install that worked before and lost its stored CA.